A compliance gap in Anthropic's regulatory-legal plugin is closed only when a person has taken the action that resolves it and a resolution note describing that action has been supplied. Both are required, and nothing in the tracking process shuts a gap automatically. Closing gaps by itself is the first item on the list of things that the gap-surfacer skill, in the claude-for-legal repository, says it does not do.